**Q: Why does infringement-triage care about CourtListener?**

CourtListener is one of two integrations that the skill checks for, the other being Solve Intelligence. The ip-legal `infringement-triage` skill in Anthropic's claude-for-legal repository has Claude read `## Available integrations` in the practice profile because each of those tools affects whether the triage can cite case law, prior rulings or prior art. Having them does not turn the triage into a verdict. The skill also reads the profile's `## Decision posture on subjective legal calls` heading and states that it never concludes on a subjective threshold. It flags the factors, and an attorney decides.